**The format of `results_url`**

`results_url` is the field on a Message Batches API batch object that holds the address of the batch's results. For an ended batch in the Claude Cookbook tutorial of October 8, 2024, retrieved with the Anthropic Python SDK's beta batch methods, it has the form `https://api.anthropic.com/v1/messages/batches/{batch_id}/results`, where `{batch_id}` is the batch's own ID. While the batch was still in progress, the field was `None`.

```
results_url='https://api.anthropic.com/v1/messages/batches/msgbatch_011FAkvqkL8pEskdyS3xdmNW/results'
```